Tendai maintains an internal server that gives an AI assistant access to her warehouse's inventory functions. Whenever her team adds a new function, connected apps keep showing the old menu until someone restarts them. She wants the server to announce the change.

The Model Context Protocol (MCP), specification version 2026-07-28, has a notification for this. A server that declared `listChanged` in its `tools` capability SHOULD send `notifications/tools/list_changed` whenever its set of available tools changes. The recipients are the clients that have opened a `subscriptions/listen` stream with `toolsListChanged: true`.

Tendai's server first declares the capability:

```json
{
  "capabilities": {
    "tools": {
      "listChanged": true
    }
  }
}
```

After each new inventory tool goes live, it then sends the notification to each client listening on such a stream.